**`items.tools.mcp_toolset.configs`**

`items.tools.mcp_toolset.configs` is an attributes list in the `anthropic_beta_agents` data source of the Anthropic Terraform provider, a public beta for managing Claude Managed Agents resources as code. Each entry has three read-only attributes: `name` (String), `enabled` (Boolean) and `permission_policy`, which is the permission policy for tool execution.

```
items.tools.mcp_toolset.configs
  enabled            (Boolean)
  name               (String)
  permission_policy  (Attributes)
```